For a year, a library's book-tagging job has used Claude Haiku 4.5 on Claude API version `2023-06-01` with `temperature` 0.2 and `top_k` 40. The day a developer enabled extended thinking for ambiguous titles, those calls started returning 400 errors.

Thinking narrows the accepted sampling values on Claude Opus 4.6, Claude Sonnet 4.6, Claude Opus 4.5 and Claude Haiku 4.5 in this API version:

| Parameter | Without thinking | With thinking |
| --- | --- | --- |
| `temperature` | 0–1 | Only 1 |
| `top_p` | 0–1 | 0.95–1 |
| `top_k` | 0 or more | Not accepted |

Anything outside these ranges returns a 400 error. For the requests that think, the job removes `top_k` and either omits `temperature` or sets it to 1. The requests without thinking can keep both original values.